**Q: What kinds of campaign goal does Anthropic's Marketing plugin recognize, and how is each one measured?**

A: The plugin's campaign-plan skill names five objective types, each paired with its own measures:

- **Awareness** increases brand or product visibility and is measured by reach, impressions, and share of voice.
- **Consideration** drives engagement and education and is measured by content engagement, email signups, and webinar attendance.
- **Conversion** generates leads or sales and is measured by signups, demos, purchases, and pipeline.
- **Retention** re-engages existing customers and is measured by churn reduction, upsell, and NPS.
- **Advocacy** turns customers into promoters and is measured by referrals, reviews, and UGC (user-generated content).